**For debugging, I want to read what the advisor actually tells my agent. Under what setup does Claude Managed Agents send that as real text?**

You need a plaintext advisor, meaning an advisor model whose advice reaches the client as readable text instead of `[{"type": "redacted"}]`. One such model is `claude-opus-4-8`, and it is valid only when the agent's own model is `claude-opus-4-8` or below. A Python example pairing equals:

```python
agent = client.beta.agents.create(
    name="Backend engineer",
    model="claude-opus-4-8",
    system="You implement backend features end to end.",
    multiagent={
        "type": "multiagent_20261001",
        "advisor": {"type": "enabled", "model": "claude-opus-4-8"},
    },
)
```

The Managed Agents beta validates the pairing when the agent is saved, and an invalid one returns a 400. An agent on `claude-sonnet-5-6`, for instance, can't use this advisor.